**`workflow_run.status_ended` and when the agent responds**

`workflow_run.status_ended` delivers the `result` of a workflow run (one execution of an agent-written program) in Claude Managed Agents (beta). The agent then gets a turn to read how the run ended, with these exceptions:

- At the budget, or while the primary thread waits on your client: the turn comes later.
- After an interrupt: it might not come.
- After an archive or termination: it doesn't come.

With async tools, the agent can read the ending while a call waits on your client.